**We've run production services for years, and my impression was that on Railway the only way to handle more traffic is adding more copies of a service. True? And where do I look when something breaks?**

That impression is only half of it. Railway's Claude Marketplace listing gives two ways to scale as traffic grows: add replicas, meaning more running copies of a service, or raise the CPU and memory available to it. For troubleshooting, Railway says it shows logs, metrics and deploy history in one place, so you can review what a service is doing and what was deployed before deciding how to scale it.